**We wrote our own provisioning scripts instead of using a template. What do we remove to end Anthropic's access, and should we expect the contents to change?**

Delete that bucket's IAM roles. For any customer-owned Amazon S3 bucket in Enterprise Frontier Safeguards (EFS, in beta), access ends when the roles are removed with the tool that created them, which in your case means your own scripts. Do this last, after the bucket's External Storage delete has finished.

The contents follow two different rules afterward. Sealed Safety Data stays in the bucket until you delete it. Transcripts and Safety Cases, if the bucket holds any, keep expiring under the bucket's lifecycle rules until you change those rules.